**Q: I'm new to QuickDesign. If I ask Claude for ads from a brand it doesn't have, what choices will I be given?**

The QuickDesign skill in the claude-plugins-community repository has Claude present three options through AskUserQuestion when a brand is missing from Spy Brands, QuickDesign's competitor ad library:

```
Brand X isn't in the Spy Brands library yet. How should we proceed?

  (a) Add it now — research the brand's Facebook page, register, scrape
      the first batch of ads (~10s). Recommended.
  (b) Try a different spelling — re-search with variants.
  (c) Skip — pick a different brand or abort.
```

Adding the brand now is the recommended choice: Claude researches the Facebook page, registers it, and the first batch of ads is scraped in about 10 seconds. Trying a different spelling repeats the search with variants of the name. Skipping lets you choose another brand or abort. The skill forbids Claude from adding the brand before you pick.